She knows her agent by name, but the developer of a moving-company quote estimator has no idea which identifiers a new session wants or what the local environment is called. On the Docker Compose development stack of self-hosted Claude Managed Agents, a session starts from two values: an agent ID and an environment ID. The stack gives its environment the name `compose-sandbox`, so both IDs can be looked up by name with the `ant` CLI.

In the terminal where `ant` is pointed at her server, she runs:

```bash
AGENT_ID=$(ant beta:agents list --format raw \
  --transform 'data.#(name=="Quickstart agent").id' --raw-output)
ENVIRONMENT_ID=$(ant beta:environments list --format raw \
  --transform 'data.#(name=="compose-sandbox").id' --raw-output)
```

The first command matches the agent named `Quickstart agent`, and the second matches the stack's environment. She then supplies the variables to `ant beta:sessions create` as `--agent "$AGENT_ID"` and `--environment-id "$ENVIRONMENT_ID"`.